Marta maintains an assistant for a university library. After she wrapped its interlibrary-loan specialist so that the main agent calls it as a tool, one eval task about opening hours dropped by a single run. That task never calls the new tool, and its trace shows no reason. Should she undo the change?

Not yet, according to Anthropic's single-agent-loop-kit. Step 4 of its skill, which turns a subagent into a tool, labels a result "unclear" when three conditions meet: it is worse by a single rep (one run of a task), the task never calls the tool, and the trace shows no cause. The recommendation in that case is more reps, done as "When a result is unclear" in the kit's `SKILL.md` describes. The person running the migration decides whether to follow it.